**`providers().google().data_controls()` in the Anthropic Rust SDK**

`client.beta().user_profiles().providers().google().data_controls()` is the beta client in the Anthropic Rust SDK for a user profile's data controls under the Google provider. It has two methods on the path `/v1/user_profiles/{user_profile_id}/providers/google/data_controls`. `retrieve(DataControlRetrieveParams)` sends `GET`, and `update(DataControlUpdateParams)` sends `POST`. Awaiting either one returns `BetaGoogleManagedDataControls`.

```rust
// params: DataControlRetrieveParams
client.beta().user_profiles().providers().google().data_controls().retrieve(params).await
// returns BetaGoogleManagedDataControls
```